# How to approve a spend limit increase request with the Claude API

When a member of your organization has asked for a higher spend limit, you can grant it with the Approve Spend Limit Increase Request endpoint. It acts on a request that is still pending.

**1. Address the request.** Send a POST to `/v1/organizations/spend_limit_increase_requests/{spend_limit_increase_request_id}/approve`, with the request's ID in the path. The `anthropic-version` header is optional.

**2. Choose the new limit.** The body parameter `amount` is a string that holds a non-negative integer in minor units of the currency, which means cents for USD. A limit of $500.00 is written `"50000"`.

**3. Choose a period, or leave it out.** `period` takes `"daily"`, `"weekly"` or `"monthly"`, or null. Without a value, the endpoint uses the period the member was blocked on.

**4. Decide about the email.** Anthropic emails the requester about the approval unless you set the optional boolean `suppress_notification`.

This call grants a $500.00 monthly limit and lets the email go out:

```bash
curl https://api.anthropic.com/v1/organizations/spend_limit_increase_requests/$SPEND_LIMIT_INCREASE_REQUEST_ID/approve \
    -H 'Content-Type: application/json' \
    -H 'anthropic-version: 2026-10-21' \
    -H "Authorization: Bearer $ANTHROPIC_API_KEY" \
    -d '{
          "amount": "50000",
          "period": "monthly"
        }'
```

A successful call has two effects. It writes a per-user spend limit at `amount` for the member who submitted the request, and it changes the request's status to `approved`. The value you send is the limit itself, so a member moving from $300.00 to $500.00 needs `"50000"` and not the difference between the two.